**Q: Got `null` for `line` on a model in Claude's Models API. Bug? And what is this field even for?**

Not a bug: `null` means that model belongs to no model line. For the rest, `line` names the line a model is part of. Claude Opus 4.5 and Claude Opus 4.6, for instance, both come back with `opus`. The intended use is grouping, such as putting related models under one heading in a model picker, so give `null` models a heading of their own.

Two cautions apply. Take the value from `line` itself and don't work it out from the model's `id`. Also accept values you haven't seen before, since Anthropic might add more lines.